**Session-only effort: `s` in `/effort` and the `--effort` flag**

The `/effort` command in Claude Code gained an `s` key in version 2.1.257, which changes the effort level for the current session only and matches `/model`. The `--effort` flag changed in the same release: it lifts a new model's default-effort hold for that session only rather than permanently. In addition, an effort picked on claude.ai for a Remote Control session now applies during the hold.